**Writing a thin HTTP wrapper for Managed Agents vaults. Is "archive" a single route that takes a flag for scope?**

No flag; there are two separate routes in Claude Managed Agents, and the path determines the scope:

```
POST /v1/vaults/{id}/archive
POST /v1/vaults/{id}/credentials/{cred_id}/archive
```

The first archives an entire vault, the set of third-party credentials tied to one end user. The second archives only the credential identified by `cred_id` within vault `id`. Whichever you call, the stored secret material is purged: all of the vault's secrets in the first case, that one credential's secret payload in the second. Vaults are in beta, so your wrapper also needs to send the `managed-agents-2026-04-01` beta header.